To restart a desk phone through the Zoom Phone API, a client sends `POST /phone/devices/{deviceId}/reboot`, the operation called `rebootPhoneDevice`. Syncing deskphones is a different call, `POST /phone/devices/sync`, whose operation ID is `syncPhoneDevice`. A list of smartphones comes from `GET /phone/smartphones`, outside the `/phone/devices` path, under the name `ListSmartphones` with a capital L. The endpoint inventory in the Zoom plugin of Anthropic's knowledge-work-plugins repository files these calls under the Phone Devices tag.